Centralized management, the Claude beta announced November 5, 2026, does not absorb everything into the parent organization, which represents a company across its Claude Enterprise and Claude Platform organizations. Each organization under that parent retains its own members, roles, settings and organization-level security controls, while single sign-on, SCIM, domain verification and groups are managed at the parent.